**We want to skip scanning for anything labeled `ide`, since those are our engineers. Reasonable?**

Not on that label alone. In Inference hooks, a Claude Enterprise feature, `source.application` (the Claude product) and `source.client` (the kind of app) are advisory routing metadata and not a trust boundary. Both can depend on what the app reports about itself, and Anthropic doesn't verify that. Waiving inspection is a security-critical decision, and your AI security server shouldn't rest such a decision on these two fields by themselves. Using them to route requests fits their purpose.